**Disk size** is a setting for the virtual machine that runs Claude Science code on a Windows PC. It needs Claude desktop app version 19.39161 or later and accepts a size of up to 100 GB. To reach it, open a chat that uses your computer, select the computer icon (**Compute**) at the top right, and select your computer under **Remote compute**. You can't shrink the disk afterward.